**Does hitting the session budget kill my workflow runs? And if I want them gone, can I interrupt at that point?**

No to both. When a Claude Managed Agents (beta) session reaches its budget, every open dynamic workflow run pauses and stays open. Each run that is not already idle gets a `workflow_run.status_idle` event.

Sending an interrupt during that pause ends no run. The runs are already paused, so no second `workflow_run.status_idle` follows, and you shouldn't wait for one. Stopping runs is done by asking the agent in a `user.message`. While the session is `idle` with `budget_reached`, that message returns 400 until you raise or remove the budget.